A sales operations lead at a software company is reviewing how Claude works with her team's Common Room workspace. She wonders how the assistant can tell which rep is asking, since the same question about accounts means different things for different people.

The answer is the `Me` object. In Common Room, `Me` represents the currently authenticated user, the person who is signed in. The partner-built Common Room plugin, kept in Anthropic's knowledge-work-plugins repository, explains in its `Me` context guide that fetching this object at the start of a session gives the language model context for two jobs. One is personalizing what it produces, and the other is scoping queries correctly. Timing is part of the design: retrieving the object early means the model has the user's identity before it begins the work that depends on it.